**The `escalated_to_human` audit event**

`escalated_to_human` is the `event_type` stored in the `audit_events` collection when a person reviews a case in the Claude Cookbook MongoDB Atlas fraud-review example for Claude Managed Agents. Its `event_data` holds two values: the agent's `recommended_decision` and the reviewer's `human_decision`. For the example case `txn-review-struct`, the event had `severity=warning`, both values were reject, and the decision record showed `reviewed_by=human`. This Python snippet reads the fields from an audit document `a`:

```python
if a["event_type"] == "escalated_to_human":
    ed = a["event_data"]
    extra = f" (agent recommended {ed['recommended_decision']}, human decided {ed['human_decision']})"
```